The audit rule of `/math-proof:siege`, a skill in Anthropic's math-proof plugin, applies every round. It is triggered when a result file gives a complete written proof or refutation of the goal, or of a goal the judge raised away from, that fewer than two verify queries have certified. The refutation of a raised goal is excluded. The round must then include the missing one or two independent verify queries, which check the written chain step by step. If several files give complete proofs, the judge picks the most complete and sends both checks against it. A third is added only if it checks something the two do not.